Minor units are the format for all money in the Claude Enterprise Spend Limits API. A minor unit is the small denomination of the organization's billing currency, which means cents when the organization is billed in USD. The values arrive as strings rather than JSON numbers, so `"50000"` stands for $500.00 USD. To show dollars, parse the string as a decimal and divide it by 100. Binary floating-point should be avoided for large values.